**Troubleshooting tool changes in the Anthropic Ruby SDK tool runner**

These entries concern the beta runner from `client.beta.messages.tool_runner` and its `#add_tools` and `#remove_tools` methods, which need `betas: ["inline-tools-2026-09-15"]`.

**A call to a newly added tool gets the "not found" error result.** Check what was added. A raw definition, as opposed to an `Anthropic::BaseTool` object, is sent as given and the runner never runs it. A client tool defined this way has nothing behind it, so calls to it get "not found". Server tools such as `{type: "web_search_20250305", name: "web_search"}` are raw definitions too and are likewise not run by the runner. Adding a raw definition also stops an existing tool with that name from running.

**A call gets "not found" right after a removal.** This is expected. `#remove_tools`, given tools or names such as `"find_free_slots"`, takes effect at once, even for a call already present in the message being handled. The tool stays out until it is passed to `#add_tools` again. For a server tool, removal does nothing more than tell the model.

**An `mcp_toolset` definition was added without its server.** The definition needs its MCP server listed in `mcp_servers:`, and `#add_tools` leaves that parameter alone.

**A change never reached the API.** If the run ended while the change was still waiting, it is not sent. That holds even when `#compact_before_next_turn` (the method that schedules a summary of the conversation, under the `compact-2026-09-04` beta) compacts after that last turn.

**The runner raised `Anthropic::Errors::Error` after `tools:` was edited through `#params`.** The runner is on a message thread, its default mode, where this edit is rejected. With `thread: false` the edit works, at the cost of missing the prompt cache.